**Two quick ones about the research-agent demo's PDF skill: what should I build a brand-new PDF with, and what reads scanned pages?**

For creating PDFs, the quick reference table of the `pdf` skill in the research-agent demo of anthropics/claude-agent-sdk-demos names reportlab as the best tool, using either Canvas or Platypus. In the skill's examples, Canvas draws text and lines at coordinates through `canvas.Canvas`, while Platypus builds a document from elements such as `Paragraph` with `SimpleDocTemplate`.

For OCR (optical character recognition) of scanned PDFs, the table names pytesseract, with the condition that the PDF be converted to images first.